Now and then, Owen's kiosk-testing agent loses its connection in the middle of an action during shutdown. His cleanup code disconnects from the machine first and calls the parent class afterward.

The order is the problem. In a driver for the beta computer toolset in the Anthropic Python SDK, a subclass of `BetaAbstractComputerToolset20260801`, the parent's `close()` waits for calls in flight. His override should call `super().close()` first and only then close the backend, the object that reaches the desktop.

The constructor also has a duty to the parent: it passes options along with `super().__init__(**options)`, so settings such as `confirm`, the function that approves calls, reach the toolset.

```py
class MyDesktop(BetaAbstractComputerToolset20260801):
    def __init__(self, backend, **options):
        super().__init__(**options)
        self.backend = backend

    def close(self) -> None:
        super().close()  # first: it waits for calls in flight
        self.backend.close()
```